**Operator's diary: the first three days of log verification**

I am keeping notes while bringing up `axt-verify`, Anthropic's verifier for the Access Transparency transparency log (beta, Claude Platform), on an hourly schedule.

**Monday 10:00.** The first `run` exited `0`, with several events counted as Not logged. The Compliance API's Activity Feed served them without `transparency_log_leaf_index`, and such events are reported without failing the run. They are legitimate in two situations: the event was recorded before our log was created, or the organization was not enrolled in Access Transparency at the time. I read the list, and all of them predate the log. An entry dated after log creation, within an enrolled period, would be unexpected, and the exit status would not flag it. Reviewing this list in the summary or the `--json` output is now a standing task.

**Tuesday 14:00.** One event is Pending, meaning that its index lies beyond the latest published checkpoint (the signed statement covering the log so far). The exit status was still `0`. The tool recorded the event and will fail it only if coverage takes longer than 24 hours.

**Tuesday 14:10.** Out of curiosity I exported that event and ran `axt-verify events FILE` on it. The command waited about a minute, reported the event as not yet covered, and exited `3`. The remedy is to try again later. I wrote down the time, because the same result on two runs at least a day apart counts as a verification failure and gets escalated like exit status `1`.

**Tuesday 15:00.** A newer checkpoint covers the index, and the hourly `run` verified the event.

**Wednesday 09:00.** I repeated `events FILE` on the export. The event verified, and the exit status was `0`.